**Does the Zebra BI plugin colour variances green and red when it charts a range I've selected in Excel?**

Yes. In the Zebra BI plugin for Claude, the `excel-visual` skill works on the data you have selected in Excel and converts it into a Zebra BI chart or table in IBCS notation. The visual sets actuals against a comparison, which can be the previous year, the plan or the forecast, and the variances are marked in green and red. Selecting actuals and plan figures, for instance, gives you actuals against plan with those colour marks.